**Q: I always assumed `disabledBuiltinTools` was all-or-nothing. Our developers need web search in Code sessions, but we want it gone from the Claude tab. Am I stuck?**

No, provided that your devices run Claude Desktop 19.9903.0 or later. In Claude Desktop on third-party (3P), write the entry as an object with `surfaces`, which names the parts of the app to remove the tool from. `"claude"` means the Claude tab and `"code"` means Code sessions.

```json
[{ "tool": "WebSearch", "surfaces": ["claude"] }, "mcp__none__none"]
```

This list removes Web Search from the Claude tab and keeps it in Code. The plain name `mcp__none__none` matches no tool. It belongs there because an earlier version turns off every built-in tool when all entries are objects.